A test engineer finds her checks marking good answers wrong, because several answers can be valid.

Cainex faces this in medical coding, where a record can have more than one acceptable coding. Its back-test therefore is not a string match, CTO Uriah Israel explained in Anthropic's "The Claude Code guide for startups" (August 20, 2026). The check combines semantic matching against accepted sets with a judge that asks, "Is this a real error or just a different valid path," and Claude Code adds its own comparisons.

A candidate change runs across a golden set (verified question-answer pairs) plus random samples, surfacing regressions before anything ships. What returns is a short list: suggested edits, the records it couldn't resolve, and the questions it wants answered. Israel said engineers spend their time on genuinely hard cases rather than the mechanical 80%.